A partnerships representative at a payments startup gets confidentiality agreements from prospective partners most weeks. Each one goes into the legal queue, and he waits, even though he suspects many need little attention from a lawyer.

The nda-review component of the Commercial Legal plugin for Claude targets this bottleneck. It is a reference for fast triage of inbound NDAs (non-disclosure agreements), sorting them into three categories: GREEN, YELLOW or RED. The stated purpose is that the team spends lawyer time only on the NDAs that need it.

The component is built for sales and BD (business development) staff to self-serve before contacting legal. That describes the representative's role, so he can get an incoming NDA triaged into one of the three categories first and then contact legal with that result in hand.